`chat_cowork_unified` is a `product` value in the legacy Claude Enterprise cost report, `GET /v1/organizations/analytics/cost_report` (scope `read:analytics`). It stands for Chat and Cowork unified, which is Cowork's features inside claude.ai chat. For a member who has it turned on, chat and Cowork usage is reported under this value in place of `chat` or `cowork`. The `products[]` filter accepts `chat_cowork_unified` only where Chat and Cowork unified is available.